Spans are the units that make up OpenTelemetry traces on Claude Platform. Each span has a name and carries attributes, and spans are related to one another as parents and children. Reading a Claude Platform trace therefore means looking at three things: the span names, the parent-child structure between spans, and the attributes on the span of interest.